`\Anthropic\Core\Exceptions\APIStatusException` in the Anthropic PHP SDK exposes a `->type` property for programmatic error classification. After catching the exception from a Claude API call, code can inspect this property to tell one kind of failure from another. Its values include `"rate_limit_error"` and `"overloaded_error"`, among others, and the string is read with `$e->type?->value`.